A contractor adds a client's freshly cloned project to her Claude Code session, opens its tab in the `/diff` pane, and reads `Diff unavailable` with a reason beside it. Her own project's tab works.

Claude Code's `diff` mod runs git itself only in the repository the session started in. The reason is that git obeys a repository's own settings, and those can start other programs. Every other repository is read through `$.vcs.diff`, which refuses some of them. One example is a repository the person hasn't trusted, if its settings are unusual or commands run in a sandbox. When `$.vcs.diff` refuses, the pane shows `Diff unavailable` together with the reason, which tells her why the client's project was not read.